**Q: How does the K-12 lesson plan skill get precise math diagrams, with ticks that line up and labels that don't overlap?**

Claude writes and runs a short Python script each time instead of drawing the figure by hand in HTML. That instruction is in `rendering/claude-artifact.md` of the `k12-lesson-plan-creation` skill in anthropics/k12-teacher-skills. If the sandbox has matplotlib, Claude uses it, since it lays out axes, ticks, labels and charts and writes both formats:

```python
fig.savefig("figure.svg")
fig.savefig("figure.png")
```

Without matplotlib, Claude writes plain SVG from the standard library. The figure is sized in inches, through `figsize` or at 96 px per inch in SVG, so that it prints at true size. Each figure is drawn once and reused wherever it appears in the lesson.